A market-research tool sends Claude large bundles of survey answers and wants the longest report possible. The developer estimates each bundle's size and subtracts it from the model's capacity to choose an output limit.

That arithmetic is unnecessary on the Claude Messages API. The `stop_reason` field, which explains why generation ended, has a value `model_context_window_exceeded` for responses that filled the model's context window. The developer can set a large `max_tokens` without calculating the input token count, then check the field afterward. With the Anthropic Python SDK:

```python
response = client.beta.messages.create(
    model="claude-opus-5-6",
    messages=[{"role": "user", "content": prompt}],
    max_tokens=20000,
)

if response.stop_reason == "model_context_window_exceeded":
    print("Context limit reached")
```

The call goes through `client.beta.messages.create`, and `prompt` holds the survey bundle. When this value comes back, the report has the maximum possible tokens for its input size and should be treated as truncated.